**Q: In the Claude Enterprise role editor I see "Directory management" and "Claude Design Admin." What do those two do, and why can't I set them to view-only?**

Both are admin permission areas for custom roles that have a Manage level but no View level.

- **Directory management** lets a member submit and manage directory listings, and view observability for listings your organization has published.
- **Claude Design Admin** lets a member publish design systems, set the organization's default design system, and delete design systems.

Each is granted whole, so a Claude Design Admin who can publish design systems can also delete them. The Libraries permission at Manage already includes directory management. Both permissions apply only to members whose role is set to "Custom."